**Q: I'm writing our runbook for a Claude Enterprise MCP tunnel certificate option change. Could you give me the closing sequence, starting from a passed tool call test on the new install?**

Four steps, in this order:

1. Move any added Docker Compose hosts: remove each and add it again from the second install, using the host's own name and directory.
2. Remove the first install with its own name and directory, unless you removed it early. An Owner revokes its CA if nothing else uses it.
3. Add back any hosts that you removed earlier, with the second install as their first host.
4. Optionally, on Helm, raise the second install's `gateway.replicaCount` to the first install's value and apply the change.